Ravi, a cloud engineer at a retailer, has a split setup: the Claude apps gateway runs in one AWS account, while the company's Amazon Bedrock access sits in another. He asks how the gateway can reach Bedrock under a role from that second account, and whether each developer can get a separate session.

The answer is `assume_role`, which Claude Code 2.1.281 added for the gateway's Bedrock upstreams, the upstreams through which it calls Bedrock. With `assume_role` set on an upstream, the gateway assumes an IAM role through STS and calls Bedrock as that role. The role may live in another AWS account if needed, which matches Ravi's layout. Giving each developer a session of their own is optional, so he can choose one session per developer or leave that off.